Diego's weekly report command in his Claude Code plugin runs slowly. It walks through a list of item IDs and fetches each one from an outside service.

That loop is the pattern to avoid, according to the tool-usage guide in the mcp-integration skill of Anthropic's plugin-dev toolkit. Its performance advice for MCP (Model Context Protocol) tools is to make a single search call with filters and then process all the results, in place of many individual queries.

Avoid:

```markdown
Steps:
1. For each item ID:
   - Call mcp__plugin_api_server__get_item
   - Process item
```

Prefer:

```markdown
Steps:
1. Call mcp__plugin_api_server__search with filters:
   - project_id: "123"
   - status: "active"
   - limit: 100
2. Process all results
```

The first version makes one call per item. The second makes one call, with filters such as `project_id`, `status` and `limit` selecting what comes back.